Whether Claude Code offers the keyless Console sign-in depends partly on the login method a settings file selects. After a failed login, users can still get to it if the file specifies `"console"` and nothing more. It is no longer offered in sessions covered by a file that specifies `"claudeai"`, whichever settings file that is. The key that takes these values is `forceLoginMethod`, as in `{"forceLoginMethod": "claudeai"}`.